`featuresOptions` is the object inside a Zoom Video SDK UI Toolkit config that toggles feature components on or off. The toolkit is a pre-built video chat interface, and each key in this object names one of its components, such as `video`, `audio` or `chat`. The quick start in the partner-built Zoom plugin for Claude turns on eight of them:

```javascript
featuresOptions: {
  preview: true,
  video: true,
  audio: true,
  share: true,
  chat: true,
  users: true,
  settings: true,
  leave: true,
},
```